Overly broad tasks given without enough context are a common source of frustration for people new to agentic coding tools, Anthropic notes in its guide to scaling agentic coding. Its remedy is to define success in tests first, covering required functionality, edge cases and error handling, and then add only enough code to pass one test at a time. For authentication, that might mean basic login validation, then password hashing, then session management. This approach is test-driven development.